An inclusion proof from the transparency log (beta), the append-only, signed record of an organization's Access Transparency events, does not cover every value on an `anthropic_access` activity in the Compliance API Activity Feed. One string falls outside the proof because it is not among the log's leaf fields. It holds the UUID of the content's workspace and appears only for workspace-scoped access. That field is `workspace_uuid`.